**Onboarding note: keep vault credential work outside the sandbox**

If you are new to Claude Managed Agents, expect sandbox code to have less reach into the Claude API than code elsewhere. The product is in beta, using the header `managed-agents-2026-04-01`. When code runs in a `limited` cloud sandbox, certain Claude API calls fail with 400, 403 or 404, and a valid key does not prevent the 400 and 403 cases.

Vault credentials are one area where these restrictions apply. Suppose a setup script placed in the sandbox does two things.

First, it sends a vault credential request that is refused because of what it put in `auth` (the field is `Auth` in C# and Go). The response is a 403 whose message begins:

```text
Requests sent from a sandbox with restricted network access are not allowed to set
```

Second, it asks the API to validate an `mcp_oauth` vault credential. That request gets a 400 whose message begins:

```text
Requests sent from a sandbox with restricted network access are not allowed to validate a credential.
```

The two messages share most of their opening words, so read through to the verb and note the status: `set` goes with 403, and `validate a credential` goes with 400.

Both steps belong outside the sandbox, so move them there. A restriction message may end by suggesting a sandbox with full or unrestricted network access. Don't follow that suggestion, because `unrestricted` networking lets anything in the sandbox leave it.